Before a VS Code user removes a marketplace or turns off a plugin that the project's shared `.claude/settings.json` enables, Claude Code 2.1.285 asks for confirmation. If a plugin action fails, a popup explains what happened and, when a fix exists, offers it. Installing a plugin with options prompts for those still unset, and they can be edited afterward through a gear on the plugin's row. All of this happens in the Manage plugins dialog.